**A spreadsheet that counted only one model**

To size a new storage bucket, the developer of a podcast transcription tool tallied only her Claude Fable 5.2 calls. The other models in the same Claude Platform workspace, which draft episode titles, were left off the sheet because they have no data retention requirement.

Her bucket is for Enterprise Frontier Safeguards (EFS), a beta offering that gives eligible organizations Zero Data Retention with Claude's most capable models. On Claude Platform its scope is the entire workspace. From the moment EFS takes effect there, every request to every model falls under it, even models that don't require data retention, so her planning should include the title-drafting traffic.

Coverage means Messages API requests. Data that features store for themselves, such as Files API uploads and Batch API results, is outside EFS. Protected health information must never go to an EFS workspace.